**Will I get label names if I build everything on the Activity Feed?**

You won't. The Claude Compliance API's Activity Feed doesn't return `label_name`, the Microsoft Purview sensitivity label name stored in a file. Get file metadata and Get chat messages can return it for chat files, but not always. Files uploaded before December 9, 2026 have no `label_name`, and some newer files don't store one.

A feed-only design can still work, because each label entry has `label_id`, the label's GUID. List your labels in Microsoft Purview to map that ID to a display name. Sensitivity labels are in beta for Claude Enterprise organizations, and some organizations don't get them.